A simple agent built on the Claude Managed Agents beta should go without workflow runs, in which every participating agent uses tokens. If that agent uses the `multiagent_20261001` type, creating it with no workflow configuration yields the opposite result: dynamic workflows arrive enabled. Getting them off means saying so in the agent's config, with the following setting:

```json
"workflows": {"type": "disabled"}
```